Two addresses matter when building against Revenue Accelerator: where requests go and where the canonical definition of the endpoints is published. The Zoom plugin for Claude, in the anthropics/knowledge-work-plugins repository, records both. The machine-readable definition is an OpenAPI JSON document at https://developers.zoom.us/api-hub/iq/methods/endpoints.json, whose address contains an `iq` segment. Requests use `https://api.zoom.us/v2`, which the plugin gives as the base URL of the Zoom Revenue Accelerator API.